# Troubleshooting: a claude.ai/code/new link didn't apply its model or mode

**Symptom.** You shared a `https://claude.ai/code/new` link, which prefills the new Claude Code session page in the Claude mobile app. It included `model=claude-sonnet-5-5` or `mode=code`, but the recipient got their usual model or a different permission mode.

**Expected result.** The `model` parameter makes that session run on the given model ID and leaves the recipient's default model unchanged. The value `mode=code` selects Accept edits mode for a cloud session, or Manual mode for a Remote Control session (one running on the person's own computer and driven from the phone).

**Check whether the app is installed.** Without it, the link opens in the browser. The browser reads the prefill parameters for claude.ai/code and disregards `branch`, `mode`, and `model`.

**Check the app version.** Support for `model` starts at version 1.261109 of the Claude app for iOS and version 1.261118 of the Claude app for Android.

**Check the recipient's account.** The app drops `model` and stays on the person's default model when any one of these is true:

- The linked model isn't something they can select in their model picker.
- Their organization decides the model for them.
- The linked model supports Auto mode, another Claude Code permission mode, while their default model does not. This rule exists because the app never lets a link hand someone access to Auto mode.

**Check for Android account differences.** Some Android accounts have two further exceptions. On those accounts, the app pays no attention to `mode=code`, and it also skips any linked model that lacks Auto mode support.